Treating the first response as the whole answer is a mistake when reading rate limits from the Claude Admin API, which manages an Anthropic organization. Pagination applies to the organization-level and the workspace-level list alike, so each needs the paging approach used for members or API keys: an SDK's auto-pager, or cursor pagination over raw HTTP. In Python SDK spelling under `client.beta.organization`, the two lists are `rate_limits` and `workspaces.rate_limits`.

```python
for item in client.beta.organization.rate_limits.list(model="claude-opus-5-6"):
    print(item)
```